**If I set my CSS breakpoints at the usual tablet and desktop widths, I've picked the right ones, haven't I?**

Not necessarily. Anthropic's article "Build responsive web layouts" says that choosing the right breakpoints, the viewport widths at which media queries change a layout, requires understanding the specific content and not just generic device categories. Widths such as 768px for tablets and 1024px for desktop are the common starting points, but content can fail somewhere in between. The article's example is a navigation menu that might need a breakpoint at 920px because that is where its menu items wrap, "not because any device specification suggests it."